**How accurate is Claude Sonnet 5 at sums and group-bys over a CSV of a couple thousand rows?**

That depends heavily on how the data reaches it. Anthropic asked 25 aggregate questions (sums, filtered counts, group-bys and a date filter) over a 1,862-row public CSV, with reference answers computed by pandas.

Pasted into the prompt, the table took about 91,000 input tokens on every request. Claude Sonnet 5 got 7 of 25 right, and the run cost $5.01. With the file uploaded through the Files API and queried with code execution, it answered all 25 correctly for $0.40, roughly a twelfth of the cost. Claude Opus 5 showed the same pattern. Neither approach used prompt caching.